**What the network setting on a shared cloud environment leaves open**

Three kinds of traffic from a Claude Code cloud session are not restricted by the network access setting that Owners apply to a shared environment: traffic for connectors, for GitHub and for the Anthropic API. Anthropic states this in its November 23, 2026 guide to securing coding agents. Owners choose that network access environment by environment. By default, cloud sessions can reach package registries, GitHub and cloud SDKs, a set that the guide calls Anthropic's trusted list.